Anthropic Support covers Claude itself for customers of Claude Models on Google Cloud (Anthropic managed), the Anthropic-run Claude API that is reached through a Google Cloud project. Its scope includes the models, errors returned by the API, and rate limits. Google Cloud account, access, and billing questions are handled separately by Google Cloud Support. Instructions for reaching Anthropic Support are at https://support.claude.com/en/articles/9015913-how-to-get-support.